Three features in a pet-sitting marketplace share Claude Haiku 5.5: a booking chat, a routine that pulls dates from messages, and an agent that searches sitter profiles against a long list of owner rules. All three run at the cheapest setting, and the agent sometimes quits before checking every rule.

Claude Haiku 5.5 is built for high-volume, latency-sensitive work such as classification, extraction and routing, and it supports all five effort levels through `output_config.effort`. `low` is cheapest and fastest, but in long agent prompts Haiku 5.5 is more likely at `low` to skip a search, skip a check or stop early.

Match the level to the job. `low` fits chat, short tool tasks and simple high-volume requests. `medium`, the default, covers most work, including agentic coding. `high` fits knowledge work, longer agent tasks and strict instruction following, which describes the sitter search.